# Gene Filtering and Rare Populations in Single-Cell RNA-seq Quality Control

Quality control (QC) of single-cell RNA-seq data removes poor cells first and sparsely detected genes second. The scverse QC guidelines in the single-cell-rna-qc skill, part of the bio-research plugin in Anthropic's knowledge-work-plugins repository, set the order this way: after cells have been filtered, genes detected in fewer than 20 cells are removed.

The guidelines explain the choice of 20 as a balance between noise reduction and information retention. They credit the step with three benefits: the dataset becomes smaller, computation runs faster, and noisy genes are removed.

The cutoff also has a cost. A very rare marker gene may fall below 20 cells and be lost. When a study concerns rare populations, the guidelines therefore suggest lowering the cutoff to 10 cells.

The same concern applies to the earlier step of filtering cells. That step uses the median absolute deviation (MAD), a measure of spread that is robust to outliers:

```
MAD = median(|X - median(X)|)
Outlier bounds = median ± n_MADs × MAD
```

A higher number of MADs widens the bounds, so more cells are kept. The guidelines suggest this more permissive setting in three situations: when rare cell populations are being studied, when the dataset has high technical quality, and when cell types naturally have extreme values. Their example of the last case is neurons with a high mitochondrial percentage (MT%), the share of a cell's counts that comes from mitochondrial genes.

A study of rare cell types thus has two adjustments available under these guidelines: a higher MAD threshold for cells, and a gene cutoff of 10 cells in place of 20.